**An agent that must not run again after recovery**

You may need an agent to stay stopped while you recover a self-hosted Claude Managed Agents server from an earlier backup. If the pause or forced stop happened after that backup was taken, the restored database has no record of it, and later archives and deletes are reversed too. The fix is to hold back sandboxes until an administrator has redone each action, using an administrator's credential in a terminal prepared as for pausing agents. This procedure is called keeping a pause through a database restore.